**How do I authenticate curl for session resources on Claude Platform on AWS?**

*Do I put my Anthropic key in a bearer header like usual?*

The documented AWS example doesn't use a bearer key. It signs the request with AWS SigV4 (AWS Signature Version 4), using your AWS credentials. This is the full command for the beta List Session Resources endpoint of Managed Agents:

```bash
curl https://aws-external-anthropic.$AWS_REGION.api.aws/v1/sessions/$SESSION_ID/resources \
    -H 'anthropic-version: 2026-10-21' \
    -H 'anthropic-beta: managed-agents-2026-04-01' \
    --aws-sigv4 "aws:amz:$AWS_REGION:aws-external-anthropic" \
    --user "$AWS_ACCESS_KEY_ID:$AWS_SECRET_ACCESS_KEY" \
    -H "x-amz-security-token: $AWS_SESSION_TOKEN" \
    -H "anthropic-workspace-id: $ANTHROPIC_AWS_WORKSPACE_ID"
```

Three lines handle authentication. `--aws-sigv4` names the region and `aws-external-anthropic`, `--user` supplies the access key ID and secret, and the `x-amz-security-token` header carries the session token.